**Measuring performance before caching is turned on**

To judge what prompt caching saves on the Claude API, you first need a run in which the model reads the whole prompt with nothing reused. In the Claude Cookbook tutorial published August 14, 2024, that reference run sent Pride and Prejudice to `claude-sonnet-4-5`, which processed all of the roughly 187k input tokens in the ordinary way; the response reported 187,363 input tokens. The run was obtained by leaving the `cache_control` parameter, which marks content for caching, out of the request entirely. This is the baseline, or non-cached, call.